A developer at an e-commerce analytics company clears a merchant's eligibility flag on the Claude API and closes the ticket. Later she sees that the merchant's requests are still leaving through the same workspace as before, the one with zero data retention (ZDR).

Claude Platform is working as designed here. The flag is the eligibility mark on the end customer's user profile, stored as `efs_edc_20261119` in `policy_attestations`. Taking it off does not stop that customer's requests from being sent with ZDR; your own workload has to stop sending them that way.

The correct order has two steps. First, stop sending the merchant's requests with ZDR. Second, update the user profile with the `platform-efs-attestation-2026-11-05` beta and set `efs_edc_20261119` to `null`. The second step applies only if the merchant doesn't also have Enterprise Frontier Safeguards through you.